**Q: I assumed the resource name in my Claude Code Foundry config was only a label for my own reference. Does a typo in `ANTHROPIC_FOUNDRY_RESOURCE` really matter?**

It matters, because the value is more than a label. The Claude Code CLI builds the Microsoft Foundry endpoint URL from whatever `ANTHROPIC_FOUNDRY_RESOURCE` contains. An incorrect name, such as a typo or a leftover placeholder, therefore sends Claude Code to a host that doesn't exist. The symptom is repeated connection errors on your first prompt, which is when Claude Code connects to the Azure resource.

Set the variable to the exact resource name you noted when you created the resource in the Microsoft Foundry portal. Running `/status` in Claude Code displays the resource name or base URL in use, so you can compare it with the portal.